# Three gates to pass before relying on `strict: true`

Strict tool use is the Claude API feature that holds Claude's tool inputs to a JSON Schema. Its status is stable. Whether a given project can use it comes down to platform, model and schema.

## Gate 1: the platform

The feature is stable on each of these:

- Claude API
- Amazon Bedrock, and Amazon Bedrock (bedrock-runtime)
- Claude Platform on AWS
- Claude Models on Google Cloud, in both the Anthropic managed and the Google managed form
- Microsoft Foundry

## Gate 2: the model

| Family | Supported model IDs |
|---|---|
| Fable | `claude-fable-5-2`, `claude-fable-5-1`, `claude-fable-5` |
| Mythos | `claude-mythos-5-2`, `claude-mythos-5-1`, `claude-mythos-5`, `claude-mythos-preview` |
| Opus | `claude-opus-5-6`, `claude-opus-5-5`, `claude-opus-5`, `claude-opus-4-8`, `claude-opus-4-7`, `claude-opus-4-6`, `claude-opus-4-5-20251101` |
| Sonnet | `claude-sonnet-5-6`, `claude-sonnet-5-5`, `claude-sonnet-5`, `claude-sonnet-4-6` |
| Haiku | `claude-haiku-5-5`, `claude-haiku-4-5-20251001` |

Support is not confined to the 5 series. Six of the IDs above are 4-series models: four Opus versions, one Sonnet and one Haiku. Two of those six carry a date suffix, `claude-opus-4-5-20251101` and `claude-haiku-4-5-20251001`.

## Gate 3: the schema

A tool's `input_schema` is written in standard JSON Schema format, yet strict tools accept only a subset of that standard. A schema can therefore be legal JSON Schema and still use something outside what strict mode supports. Compare each schema against the published JSON Schema limitations before marking its tool strict.

A team running `claude-sonnet-4-6` clears the model gate, and a team deploying on Microsoft Foundry clears the platform gate. Both still need to review their schemas.